**Q: After the Claude SDK retries a refused request on another model, where do I confirm that the fallback credit was applied?**

Look in the usage data. For client-side fallback, the beta middleware on Claude Platform that retries refusals on the models you list, the field to read is:

```
usage.fallback_credit
```

Read it on a non-streaming response, so run the request with streaming off when you do this check. The field answers the credit question specifically. To learn which models ran, read the response's `model` field and its `fallback` blocks instead.